# Troubleshooting: an MCP extension stops working between client and server

This entry covers extensions to the Model Context Protocol (MCP), the optional features that clients and servers advertise in the `extensions` map of their capabilities during `initialize`. It follows SEP-2133 (Final, created 2025-01-21), a historical record, so confirm details against the current MCP specification.

**Symptom: both sides claim support, but their identifiers differ by a suffix.**
A client that lists `io.modelcontextprotocol/oauth-client-credentials` and a server that lists `io.modelcontextprotocol/oauth-client-credentials-v2` are naming two different identifiers. A breaking change within an extension MUST take a new identifier, so the suffix points to a break. When one party supports an extension and the other does not, the supporting party MUST revert to core protocol behavior, or reject the request with an appropriate error if the extension is mandatory.

**Symptom: behavior changed with no warning.**
Read what the extension says about its stability, which it SHOULD document along with its approach to backwards compatibility. An extension MAY advertise itself as "experimental", and that label indicates it may break without notice.

**Symptom: an unexpected value in an extension field caused a failure.**
Look for missing validation. Clients and servers alike SHOULD regard fields and data that an extension introduces as untrusted, and SHOULD validate them comprehensively.

**Symptom: two extensions for the same area work in incompatible ways.**
SEP-2133 organizes extensions into repositories to avoid this failure, and it delegates much of the governance work to repository maintainers. If both extensions belong to one repository, its maintainers are the people who enforce conformity between them.